**Why a retried revocation lists fewer connections than expected**

After repeating a revocation in the Claude Platform OAuth beta, you may see some connection IDs missing from `revoked_connection_ids`. The first request can end connections before it fails to finish, those connections stay ended, and the retry leaves them out of its list while finishing the rest. Send that retry with backoff, identical parameters, and a freshly issued client assertion from your identity provider. The status that marks such an unfinished revocation is `503`.